**The `header` and `body` fields of `injection_location`**

`header` and `body` are the two fields of `injection_location`, the object that controls where Claude Managed Agents (beta) inserts the real secret of a vault environment variable credential. Name both in each request:

```json
{"header": true, "body": false}
```

A create request that omits the object enables both locations. An update request changes only the fields that it sends, so a field left out keeps the value it had.